**Questions and Answers About the Rhizome AI Plugin for Claude**

**How does Rhizome describe itself?**
Its Claude Marketplace listing uses the phrase "AI Regulatory Coworker." The listing says that Rhizome researches comprehensively and answers from facts that it can directly tie to its indexed health authority databases, which number more than 130.

**What does it hold for the EMA and EU?**
That group of datasets contains EPARs, guidelines and committee documents, as well as orphan and PIP decisions. Trials come from CTIS and EU CTR. EudraLex, MDCG guidance and EUDAMED complete the group.

**Are other authorities such as the MHRA included?**
They are. For the UK MHRA, Health Canada, Swissmedic, TGA and BfArM/PEI (Germany), the datasets include approvals, assessment reports, guidance, regulations and clinical trials.

**Does Rhizome have business and literature material too?**
For competitive context, its datasets include SEC filings, patents together with PTAB decisions, PubMed, and news from RAPS/DIA.

**Which tools does the plugin provide?**
There are ten. Seven have "conversation" in the name: `rhizome_conversation_message`, `rhizome_conversation_wait`, `rhizome_conversation_read`, `rhizome_conversation_list`, `rhizome_conversation_display`, `rhizome_conversation_stop` and `get_rhizome_conversation`. The other three are `rhizome_document_read`, `rhizome_search` and `rhizome_dataset_list`.